Getting `AZURE_FEDERATED_TOKEN_FILE`, `AZURE_CLIENT_ID` and `AZURE_TENANT_ID` into an AKS pod, so that it can use Entra Workload Identity to reach the Claude API, takes a label, a service account reference and an annotation. The pod supplies the first two:

```yaml
metadata:
  labels:
    azure.workload.identity/use: "true"
spec:
  serviceAccountName: claude-inference
```

The `claude-inference` ServiceAccount, in the namespace `inference` in this example, supplies the third:

```yaml
metadata:
  annotations:
    azure.workload.identity/client-id: <IDENTITY_CLIENT_ID>
```

The component that performs the injection once both manifests are set is the `azure-workload-identity` webhook.